**A freelancer's address keeps getting rejected**

Nadia manages projects at a design studio and wants a freelancer, who uses an address outside the company's domain, added to the studio's Anthropic organization. The IT team's script invites employees without trouble but fails for this person.

The Claude API's Create Invite endpoint, `POST /v1/organizations/invites`, has two domain-related 400 errors, reported in `error.details.error_code`.

- `cannot_invite_emails_with_unverified_domains` means that the address's domain is not one of the verified domains of the organization's parent organization.
- `email_domain_not_allowed` means that the organization restricts invites to an allowed list of email domains, and the list does not include this domain or is empty.

The code tells IT which list blocked the request: the parent organization's verified domains or the organization's own allowed domains. With the restriction on and the allowed list empty, company addresses are rejected too.